# How to add a bearer credential to a Claude Tag Bundle in Python

These steps give Claude access to a billing API from Slack by adding a credential to a Claude Tag Bundle. The Claude Tag API is a beta for Claude Enterprise organizations only.

**1. Gather what you need.** On top of the Claude Tag API prerequisites, three things are required:

- An Enterprise Admin API key in `ANTHROPIC_API_KEY`, with `write:claude_tag` to make changes and `read:claude_tag` to read.
- The Bundle's ID, which begins with `capp_`.
- An attachment of the Bundle to every Slack channel or workspace where Claude should use its credentials.

**2. Create the credential.** The `bearer` type sends an API key or token in an HTTP header. Write out the complete header value, with the scheme (here `Bearer`) included.

```python
import os
import anthropic

client = anthropic.Anthropic()

secret = os.environ["BILLING_API_KEY"]

credential = client.beta.organization.claude_tag.bundles.credentials.create(
    "capp_011CZkZjLP1cWxj5EtMmdgbq",
    display_name="Billing API",
    allowed_hosts=["billing.example.com"],
    auth={
        "type": "bearer",
        "headers": [{"name": "Authorization", "value": f"Bearer {secret}"}],
    },
)

print(credential.id)
```

**3. Save the ID.** The API answers with a `bundle_credential` object that omits the secret. Its `id` starts with `apc_`, and later requests need it. The other fields are `type`, `bundle_id`, `display_name`, `allowed_hosts`, `path_prefixes`, `auth`, `read_only`, `last_used_at`, `created_at` and `updated_at`. For this `bearer` credential, `auth` shows just the type and the header names.

**4. Test it in Slack.** A successful create call does not prove that the secret works, because the API never tries it against the service. Give it about a minute, then go to a channel where the Bundle is attached and ask Claude to use the billing service.